**Q: Does the IRC's Kristy Crabtree connect tight funding to the need for better data?**

She does. In her conversation with Anthropic about the International Rescue Committee's (IRC) Burkina Faso pilot, which built offline health dashboards with Claude, Crabtree said everybody wants the whole humanitarian industry to do more with less. With funding so tight everywhere, she said, the ability to be more flexible and more responsive to what the community needs is huge, now more than at any other time. She described the role of data directly: "The data allows us to make that decision, instead of a gut feeling."